**Q: My script launches `claude remote-control` with `--sandbox`, and after upgrading it just exits with an error. What broke?**

A: The flag is gone. Claude Code 2.1.300 removed both `--sandbox` and `--no-sandbox` from `claude remote-control`. The two flags had no effect, and passing either one now exits with an error. That means your script's `--sandbox` flag wasn't sandboxing anything before the upgrade either. Delete the flag so the command starts:

```bash
claude remote-control
```

To sandbox sessions, set `sandbox.enabled` in settings instead.